**Q: We want to feature our best customer outcome in an ad, and honestly most customers don't get numbers that good. Will the marketing-claims-review skill from claude-for-legal just tell us to add "results may vary"?**

It doesn't prescribe that phrase as the fix. The skill, part of Anthropic's product-legal plugin, lists "results may vary" or atypical results among the fact patterns that bring an additional disclosure regime into play. When the results shown aren't representative, it tells Claude to research two questions: whether a disclosure is required, and what form it must take. Claude is also told to base the answer on the requirements currently operative in the applicable jurisdictions, including platform policies and sector-specific rules, and to verify that they're current.